Before a regional election, the developer of a newsroom's headline-suggestion tool wants two answers: how near the tool runs to its Claude API rate limits on busy nights, and how much of its traffic is being cached. She has been sketching a homemade counter that tallies requests in a database table.

The Claude Console, Anthropic's web interface for developers, already draws this picture. On September 5, 2025, Anthropic added rate limit charts to the Console's Usage page. The charts let developers monitor two things over time: API rate limit usage and caching rates.

She opens the Usage page and looks at the charts for earlier busy evenings. The rate limit history shows how much headroom the tool had, and the caching rates over the same period answer her second question without any counter code.